**Sizing a database column for Claude account identifiers**

A column that holds the account identifier from signing in with Claude (beta) needs room for 255 ASCII characters and case-sensitive comparison, with the value kept whole and never parsed. The identifier is dependable inside one OAuth app only. A sibling app from the same developer gets a different value for the same Claude account. This opaque, pairwise identifier is the ID token's `sub` claim.